**Can I get the full upload URL for a file exported to a connector? One record just says "credential-redacted.invalid".**

The full URL isn't available. On a `claude_file_exported` activity in the Compliance API (`GET /v1/compliance/activities`), `destination_origin` holds only the scheme, host and port of the storage the file was sent to, such as "https://upload.example.com". The path and query are never included.

Hosts that could contain a key or token are masked. Such a host is replaced by the connector's listed upload host that it matched, for example "*.example.com". When that listed host could contain a key or token too, "credential-redacted.invalid" appears instead. The scheme and port are kept either way. The field is set when `export_destination` is "connector", unless the organization has a customer-managed key.